**`onCommandChannelConnectResult` and `onCommandReceived` overrides (Zoom Video SDK, Linux)**

`onCommandChannelConnectResult(bool isSuccess)` and `onCommandReceived(IZoomVideoSDKUser* sender, const zchar_t* strCmd)` are the two command-channel callbacks overridden by the delegate in the Zoom plugin's Linux Video SDK example. The first passes its result to `CommandHandler::OnConnectResult` and, only if `isSuccess` is true, broadcasts a hello message with `SendToAll`. The second forwards each incoming command to `CommandHandler::OnCommandReceived`. Here `m_cmdHandler` is the delegate's `CommandHandler`, the example's helper class for the channel.

```cpp
void onCommandChannelConnectResult(bool isSuccess) override {
    m_cmdHandler->OnConnectResult(isSuccess);
    if (isSuccess) {
        m_cmdHandler->SendToAll("{\"type\":\"hello\"}");
    }
}

void onCommandReceived(IZoomVideoSDKUser* sender, const zchar_t* strCmd) override {
    m_cmdHandler->OnCommandReceived(sender, strCmd);
}
```